**What order do the pieces of a `BaseModel` field line go in?**

*I keep second-guessing myself on name, type and options. Claude structured outputs, Ruby SDK.*

Read each line left to right in four parts. It opens with `required` or `optional`, then gives the field name as a symbol, then the type, and finally any extra keywords. `required :value, Float` and `optional :reason, String` show the first three parts. Keywords such as `doc:`, `min_items:` and `max_items:` come after the type and stay on the same declaration.

```ruby
class Track < Anthropic::BaseModel
  required :minutes, Float
  optional :mood, String, doc: "how does the track feel?"
end

class Playlist < Anthropic::BaseModel
  required :tracks, Anthropic::ArrayOf[Track], min_items: 2, max_items: 6
end
```

These lines sit inside a subclass of `Anthropic::BaseModel`, the class that describes your output schema. `doc:` adds a field description, and the other two keywords bound an array's length.